**SEP-2207 rejected providing guidance for Authorization Servers**

SEP-2207, the Model Context Protocol (MCP) proposal on refresh tokens created 2026-02-04, considered providing guidance for Authorization Servers and rejected doing so. It relies on the OAuth and OpenID Connect (OIDC) specifications for that guidance, because the guidance can vary. Accordingly, the requirements that the proposal specifies are addressed to two parties: MCP Clients and MCP Servers acting as OAuth 2.0 Protected Resources.